**What each Remote Control start method does when policy turns it off**

Remote Control lets a phone or browser continue a local Claude Code session. If your organization's policy disallows it mid-session, the outcome depends on how it was started:

- `/remote-control`, `claude --remote-control`, or auto-connect at session start: the session continues without Remote Control, and Claude Code archives it at claude.ai.
- `claude remote-control`: the server stops, archives the sessions it was serving, and then exits.

In both cases, the archived sessions list at claude.ai/code is where you find them again.